The user account behind a self-hosted worker in Claude Managed Agents (beta) needs permission to make directories beneath `/mnt/memory`, where memory stores are mounted. macOS hosts are prepared through their own procedure; elsewhere you create that directory and hand its ownership to the worker's user with `chown`. A host missing this permission shows two messages in the worker log: `cannot create the memory store's folder` and `the worker host must make this mount path writable`.